A technical writer uses Claude Code with a mod a colleague installed for her. Claude starts editing the wrong chapter, so she presses Esc. A small notice pops up reading `stopped · type a message to continue`, and she worries that she broke something.

She didn't, and there is nothing to repair. That toast appears when a turn has been stopped, for example with Esc, and a mod then tries to begin work on its own. Claude Code held that work back.

Once she sends her next message, mods are allowed to start work again, and some of the blocked work returns without her doing anything. Not all of it is certain to return. If the thing she was expecting from the mod doesn't reappear, she asks for it again or runs the mod's command a second time.